Claude Platform on AWS and Amazon Bedrock differ in which models get compaction with preserved thinking, the Messages API beta that lets thinking blocks stay valid in turns kept after an API-written summary. Claude Fable 5.2, Claude Opus 5.6, and Claude Sonnet 5.6 are supported on Claude Platform on AWS. Amazon Bedrock's list for this beta doesn't include any of the three.